Troubleshooting parallel tool use on the Claude API comes down to four checks, used when Claude isn't returning several tool calls per response as expected. The first is how `tool_result` blocks (tool outputs sent back to Claude) are formatted in the conversation history, which is the most common issue. The second is whether the prompting is too weak. The third is a measurement of the average number of tool calls per message, which should exceed 1.0. The fourth is whether the calls in a batch depend on each other.